**Design note: a queue-backed transcript archive on Inference hooks (Python)**

*Goal.* Collect conversation transcripts as they happen and block nothing.

*Approach.* Our Claude Enterprise organization (Inference hooks require one) could poll the Compliance API. We chose the push-based alternative: an AI security server, the HTTPS endpoint Anthropic calls for verdicts, that answers `{"action": "allow"}` to every frame and stores the frame afterward.

```python
import queue
from http.server import BaseHTTPRequestHandler, ThreadingHTTPServer

frames = queue.Queue()  # a separate worker writes these to storage


class ArchiveHandler(BaseHTTPRequestHandler):
    protocol_version = "HTTP/1.1"

    def do_POST(self):
        body = self.rfile.read(int(self.headers.get("Content-Length", 0)))
        verdict = b'{"action": "allow"}'
        self.send_response(200)
        self.send_header("Content-Type", "application/json")
        self.send_header("Content-Length", str(len(verdict)))
        self.end_headers()
        self.wfile.write(verdict)
        frames.put((self.headers.get("webhook-id"), body))


ThreadingHTTPServer(("", 8000), ArchiveHandler).serve_forever()
```

*Decision 1: reply, then persist.* The verdict is written before the frame is queued. Answering first keeps the server's round trip out of the user's critical path, so slow storage does not hold up a conversation.

*Decision 2: deduplicate on `webhook-id`.* The worker skips any frame whose header value it has already stored. The value identifies a single delivery, matches `request_id` in the body, and is sent again unchanged on Anthropic's one retry after a failed connection attempt. Those properties make it a valid idempotency key.

*Open items.* The sketch accepts all requests, unsigned ones included, and has no signature verification yet. It also listens on port 8000, while Anthropic needs a public `https://` URL on port 443, so it will sit behind a TLS-terminating reverse proxy.